An IT manager keeps a renewal calendar and wants three dates for each tunnel CA certificate: when it was added, when it runs out and whether it has been retired. The Anthropic Terraform provider's `anthropic_beta_tunnel_certificate` resource exposes these as read-only RFC 3339 datetime strings.

- `created_at` indicates when the certificate was registered.
- `expires_at` indicates when the certificate expires, and is `null` if it does not expire.
- `archived_at` indicates when the certificate was archived, and is null if it is still in the trusted set.

The two nulls mean different things. A null `expires_at` tells him there is no expiry date to put on the calendar, while a null `archived_at` tells him the tunnel still trusts the certificate.